Amara wrote two scripts for her platform team: one waves through routine actions before Claude Code performs them, and the other tidies a request's input when permission is sought. She wants to know whether her scripts' answers still count if Claude Code's own check breaks partway.

Her scripts are hooks, one on `PreToolUse` and one on `PermissionRequest`. Claude Code 2.1.323 (November 12, 2026) changed both failure cases:

- When a tool's permission check fails with an error after a `PreToolUse` hook returned "allow", Claude Code decides the call as if no hook had answered.
- When a tool's permission check fails on input that a `PermissionRequest` hook rewrote, Claude Code asks again. Where nobody can answer, it refuses the call.

Amara warns her team that an "allow" doesn't survive an erroring check, and that an unattended run can see a rewritten call refused.